**Recalculation of a past month's split by project**

Recalculation can change how a past month's usage divides among projects in Claude Platform's Usage and Cost Analytics API (beta header `analytics-usage-cost-2026-08-24`). It affects unassigned usage, meaning usage that had no project when it occurred, from before December 15, 2026 (UTC). That usage can move in three ways:

- into a project for the first time
- into another project
- into the rows with no project

After a move, the usage's tag value becomes the one that its new project had when the usage occurred.